# FAQ: who approves advancement on the MCP Contributor Ladder?

These answers follow SEP-2148, the Model Context Protocol's Contributor Ladder, a Process SEP created 2026-01-15 with Final status.

**Who approves a new Member?**
There are two options. One is approval by 2 existing Members or higher, who must come from different organizations. The other is approval by 1 Core Maintainer or Lead Maintainer.

**Who approves a new Maintainer?**
A Maintainer candidate needs 1 sponsor who is a Maintainer or Core Maintainer, plus Core Maintainer approval. A sponsor alone does not complete the advancement.

**Who approves a new Core Maintainer?**
Lead Maintainers approve advancement to Core Maintainer.

**Who approves a Community Moderator?**
The approval of 1 Core Maintainer or Lead Maintainer is sufficient.

**What does a Community Moderator handle in escalations?**
The Community Moderator is the first escalation for a Code of Conduct violation, with a Core Maintainer as the second, and the timeline is immediate. Security issues are also immediate but take another route, going to a Core Maintainer first and a Lead Maintainer second.

**Must I wait for someone to nominate me?**
No. Contributors may self-nominate when they believe they meet the requirements, or a sponsor who has observed their contributions may nominate them. Both paths are equally valid, and self-nomination is encouraged and preferred.

**Can a self-nominee skip sponsorship?**
No. The required sponsorship still has to be secured, and each sponsor confirms support in the nomination issue.